`OTEL_LOG_SYSTEM_PROMPTS` is an OpenTelemetry option that arrived in Claude Code 2.1.346. It puts custom and appended system prompts on OpenTelemetry trace spans, in terminal sessions and in SDK sessions, and it is off by default. That release also changed a related option, `OTEL_LOG_TOOL_DETAILS`, so that it additionally puts the names of the tools offered to the model on trace spans.